Suppose a developer has drafted different prompts for Claude and wants to see how their outputs differ. Viewing those outputs next to each other is possible in the Developer Console, where the feature for side-by-side viewing is named output comparison mode. It has been part of the Developer Console since July 9, 2024.